**Q: After StockPilot sends a batch of alerts, the final reply should paste them all back so I can read them, shouldn't it?**

Not according to the notify-templates skill in the StockPilot workshop (anthropics/cwc-workshops). It tells Claude not to echo the full alert text in its reply, because that text is already in the outbox, the file `/mnt/user/sinks/outbox.jsonl` where notifications are written. The final response after a batch has two parts. First comes a brief confirmation, for which the skill's example is "✓ 10 alerts sent to ops — see outbox". Second is a compact table showing each SKU (stock-keeping unit) with its on-hand quantity and days of cover.